**Self-test: the car insurance example in Anthropic's Claude support chat guide**

**1. How does the example conversation begin?**
The customer initiates the support chat, and Claude responds with a warm greeting that gets the conversation going. The customer then asks about insuring a new electric car, and Claude supplies relevant information about electric vehicle coverage.

**2. What accompanies Claude's answers about the unique needs of electric vehicle insurance?**
The answers are meant to be accurate and informative, and Claude provides links to the sources.

**3. A customer asks a follow-up question about a quote already received. Which task is that?**
It belongs to "product information." That task also includes electric vehicle coverage, unique electric vehicle insurance needs and offering source links when appropriate.

**4. Where does general information about the company belong?**
It falls under "greeting and general guidance," alongside the warm greeting and general information about the interaction itself.

**5. What must happen before Claude asks to use the quote generation API tool?**
The customer shows interest in a quote, and Claude asks a set of questions to determine the appropriate one, adjusting them as answers arrive. Claude's tool request then carries the necessary information collected from the customer.

**6. An insurer has a vast knowledge base and agents whose writing styles differ. Which two indicators for using Claude apply?**
The first is the need for quick information synthesis: Claude can rapidly retrieve, process and combine information, whereas a human agent might need time to research or check multiple sources. The second is consistent brand voice: Claude can be instructed to represent the insurer's tone and values consistently.